**How to work through the final stretch of "Building effective human-agent teams (beta)"**

These steps are for a learner who has reached the organizational material in the Claude Academy course "Building effective human-agent teams (beta)" and wants to continue to the end. The course carries a beta label.

1. Begin at "Getting your organization ready". From this point in the outline, the subject is preparing an organization for human-agent teams.
2. Continue to "Organizational checklist", the checklist that belongs to this readiness material.
3. Read "Some practical ways to get started". It is the last lesson before the quiz, and the quiz page shows it as the previous lesson.
4. Open "Course quiz". Its address is https://academy.claude.com/courses/building-effective-human-agent-teams/course-quiz. Claude Academy gives the quiz a listed time of 4 minutes.
5. Move on to "Completion badge", which the quiz page shows as the next item and which closes the course outline.

There is only one quiz to plan for. The label "Quiz 1 of 1" means that the 4-minute quiz at the end is the single quiz in the course, so the order of the closing items is the organizational checklist, the practical ways to get started, the quiz and then the completion badge.